# Briefing: what each tool does in the Eval-Driven Agent Development workshop

Anyone preparing for Eval-Driven Agent Development, Anthropic's workshop on evaluating a Claude Managed Agent that makes slide decks, needs three tools and one credential. Each one is tied to a specific step.

**Node.js (22 or higher)** is the first requirement. After cloning the repository, participants change into `eval-driven-agent-development` and run `npm install`.

**An Anthropic API key** handles authentication. It comes from platform.claude.com/settings/keys and is exported as an environment variable:

```bash
export ANTHROPIC_API_KEY=sk-ant-...
```

**The `ant` CLI (1.6.0 or higher)** creates the cloud resources. Mac users install it with `brew install anthropics/tap/ant`, while the workshop README sends Linux and Windows users to the docs. The CLI reads YAML definitions for the environment and the agent:

```bash
ant beta:environments create < resources/workshop-pptx.environment.yaml
ant beta:agents create        < resources/agent.yaml
```

These commands return IDs, and participants paste them into `src/create-slides.ts` under the names `ENVIRONMENT_ID`, `AGENT_ID` and `WORKSPACE_ID`.

**Docker (any recent version)** supports grading, and either Docker Desktop or OrbStack is acceptable. During setup, participants build the render image:

```bash
docker build -t cwc-pptx-render .
```

That image packages LibreOffice in a container for the grader to use.

To confirm the tools are ready, the README suggests `node --version`, `ant --version` and `docker ps`, the last of which should not produce an error.